**Q: Why doesn't the initiating-coverage skill call for a wrap-up memo or a next-steps doc after each task? I'd have thought that was helpful.**

A: Its deliverables policy rules those out. The initiating-coverage skill in anthropics/financial-services, a five-task workflow for equity research initiation reports, tells Claude to deliver only the outputs specified for each task. It names extras that must not be created: completion summaries, executive summaries, quick reference guides, next steps documents, task completion reports, and any other "helpful" documentation not explicitly specified. The skill's stated reason is: "These extras waste context and are not part of the professional workflow." Task 2, for instance, delivers the .xlsx financial model and nothing else.